**Capitalization in hook matchers**

*My Claude Code hook has `"matcher": "edit|write"` and never fires. Capital letters shouldn't matter for tool names, right?*

They do matter. A matcher is the pattern that a hook's configuration compares with the tool name, and matchers in Claude Code are case-sensitive. The tools are named `Edit` and `Write`, so your lowercase pattern doesn't match them. Write it this way:

```json
"matcher": "Edit|Write"
```

Whenever a configured hook fails to execute, compare the matcher pattern with the tool name and confirm that it matches exactly, capitalization included.